**Who checks the user's answers against the schema?**

Both parties are asked to do it. A Model Context Protocol (MCP) client SHOULD check every user response against the JSON schema that came from the server, and the MCP server SHOULD confirm on arrival that the data fits the schema it asked for. Each is a SHOULD-level recommendation in MCP version 2026-07-28. The two checks apply to form mode elicitation, the mode in which servers collect structured input from users by way of the client.